When a host matches both the allow list and the block list of the Claude Code sandbox, blocking wins. You can therefore pre-allow `*.example.com` in `allowedDomains` and still keep sandboxed commands away from `sensitive.cloud.example.com`. Block entries are strings written just like allow entries: domains, wildcard patterns, or IP literals, each with an optional `:port`. Any settings file can hold them under `sandbox.network.deniedDomains`, which has no default value.

```json
{"sandbox": {"network": {"deniedDomains": ["sensitive.cloud.example.com"]}}}
```